**Fact sheet: the effort parameter on the Claude API**

**Purpose.** Effort trades response thoroughness against token efficiency on a single Claude model.

**Two APIs, one model list.** On the Claude API, both the Messages API and Claude Managed Agents show effort as Available for an identical set of 19 models:

| Family | Versions |
| --- | --- |
| Claude Fable | 5, 5.1, 5.2 |
| Claude Mythos | Preview, 5, 5.1, 5.2 |
| Claude Opus | 4.5, 4.6, 4.7, 4.8, 5, 5.5, 5.6 |
| Claude Sonnet | 4.6, 5, 5.5, 5.6 |
| Claude Haiku | 5.5 |

Other platforms, such as Amazon Bedrock, have their own lists.

**Messages API.** The level goes in `output_config.effort` and covers the full request. Nothing has to be switched on, because effort is always on; omitting the field selects the default level of the model being called. With the Python SDK:

```python
import anthropic

client = anthropic.Anthropic()

response = client.messages.create(
    model="claude-opus-5-6",
    max_tokens=4096,
    messages=[{"role": "user", "content": "Compare two caching strategies for a web app"}],
    output_config={"effort": "medium"},
)
```

**Managed Agents.** Effort is always on here as well, but the setting lives elsewhere: in `effort` on the agent's model object, or in the model override of a session. When neither is given, a default level applies, and for some models that default is not the one the Messages API uses.

**Data handling.** Effort is offered on select models and is eligible for HIPAA readiness and for zero data retention. The zero data retention eligibility carries restrictions for Covered Models.